`CreateMessageResult` is the object that a Model Context Protocol (MCP) client returns for a `sampling/createMessage` request, the request through which a server samples an LLM via the client. In schema version 2026-07-28, which also marks the type deprecated, three fields are required: `model` (a string naming the model that generated the message), `role` and `content`. Two are optional: `stopReason` and `_meta`.

```ts
interface CreateMessageResult {
  model: string;
  stopReason?: string;
  role: Role;
  content: SamplingMessageContentBlock | SamplingMessageContentBlock[];
  _meta?: MetaObject;
}
```